An online chess-coaching site upgraded its Java SDK to 2.59.0. A class that handles the small pointer saying which instruction folder a beta Messages container uses now breaks, although the type name it imports still exists.

The name survived but changed meaning. The folders are Agent Skills, and on SDK releases that dropped the `skills-2025-10-02` header, the container Skill reference in the beta Messages types was renamed from `BetaSkill` to `BetaContainerSkill`. `BetaSkill` now names the Skill resource itself. The pair mirrors the non-beta types, where `Skill` is the resource and `ContainerSkill` is the reference.

The repair is to switch to `BetaContainerSkill` wherever the code meant the container reference. Its fields are the same three as before: `type`, `skill_id`, and `version`. The rename also applies from Python 1.2.0, TypeScript 0.122.0, Go 1.68.0, PHP 0.45.0, Ruby 1.67.0, and C# 12.44.0.